# How to restore Claude Desktop during a bootstrap server outage

Use these steps when devices are waiting for a connection from an unavailable bootstrap server, the endpoint that returns each user's configuration. Organizations on the Enterprise Admin Console have extra checks, and under HIPAA they should wait out the outage instead. If the server sends different settings to different groups, make one profile per group so that users keep their own connection and restrictions.

1. Remove old inference keys and outdated settings from the profile.
2. Add the server's connection, model list, restrictions, and other settings in the profile's own format, with keys such as `inferenceProvider`. If the server issues each user an inference credential, create a temporary one for the profile. Omit other single-user credentials and identifiers, such as a personal MCP server token. Copy every `allowedPluginMarketplaces` entry, because the app uninstalls the plugins of an omitted marketplace.
3. Remove `chatSessionRetentionDays`, `taskSessionRetentionDays` (earlier name `coworkSessionRetentionDays`), and `codeSessionRetentionDays`, including pre-outage values. On Windows, delete them from the registry too, since Windows keeps values that a `.reg` file leaves out. Otherwise the app can delete idle sessions unrecoverably minutes after restart, including sessions under a legal hold. The server's periods apply again when the app uses the server.
4. To keep earlier chats listed, add the `deploymentOrganizationUuid` that the server sends, or remove the key if it sends none. If `bootstrapUrl` points at the console, use the UUID in that URL.
5. Set `disableEssentialTelemetry` and `disableNonessentialTelemetry` to `true`. Both kinds of telemetry default to on without a bootstrap server.
6. Set `bootstrapEnabled` to `false`, deploy all changes together, and have users restart.

After recovery, set `bootstrapEnabled` to `true`, remove the inference keys, have users restart, and then revoke any temporary credential.